**Q: Mapping data flows for Claude Desktop on 3P. Which systems see prompts and files?**

Claude Desktop on third-party (3P) sends prompts, responses, files, and tool outputs only to the inference endpoint you configured, and it stores them only on the local machine. What happens to the content at the endpoint depends on the provider.

SSH remote sessions add a system. If you enable them, Claude Code runs those sessions on a remote host, and that host also receives the content, sends it to your endpoint, and stores it.

Include your own OpenTelemetry collector in the map if you export session activity to one. That export is metadata only by default, and prompt and tool content is an explicit opt-in.